Something odd happens in a Go sports-commentary generator: it makes a shortened version of the editor's prompt for a quick preview, and afterwards the full prompt is short as well. The code assigns the message to a second variable and edits that one. The bug appeared with the upgrade to the Claude API's Go SDK v2 (API version `2026-10-21`).

In v1, `MessageParam` was one struct with `Role` and `Content` fields, and setting `duplicate.Content` changed only the copy. In v2 it is a union whose fields are pointers, such as `OfUser` holding a `*UserMessageParam`. A copy points to the same message as the original, so setting `duplicate.OfUser.Content` changes both.

The preview should get a message of its own, built as a new literal:

```go
preview := anthropic.MessageParam{OfUser: &anthropic.UserMessageParam{
	Content: shortBlocks,
}}
```